Fatima builds booking tools for a yoga studio. Her MCP server on Cloudflare Workers still carries the generic class name from the starter code, and she wants to give it a name that fits the studio. She edits `src/index.ts` and asks herself whether anything else refers to the old name.

Two places in `wrangler.jsonc` do. The `build-mcp-server` skill in Anthropic's mcp-server-dev plugin warns that if the `MyMCP` class is renamed, both `new_sqlite_classes` and `class_name` must be updated to match. These are the lines that hold the name:

```jsonc
"migrations": [{ "new_sqlite_classes": ["MyMCP"], "tag": "v1" }],
"durable_objects": {
  "bindings": [{ "class_name": "MyMCP", "name": "MCP_OBJECT" }]
}
```

The first is in the migration and the second is in the Durable Object binding, which Cloudflare's `McpAgent` wrapper uses for session state. Fatima writes her new class name in both spots.